# Design note: the Gong credential used by Claude Tag

This note describes who creates the credential that Claude Tag uses for Gong, what it consists of, and where it is applied.

**Whose credential it is.** It is Claude's. When a member asks Claude about a Gong call in a channel, the connection to Gong is made with the credential set up for Claude, and no individual's credential is used.

**Who creates it.** Generating it takes a Gong technical admin. Gong links the resulting key to whichever admin produced it. For that reason the key should come from a dedicated admin account wherever one can be used. Gong's instructions are at https://help.gong.io/docs/receive-access-to-the-api.

**What it consists of.** The credential type is HTTP Basic, and it has two parts: an access key and an access key secret. Neither part is optional. If the Gong admin and the person configuring Claude Tag are different people, the handover has to include both values.

**Where it is applied.** The Agent Proxy, the component that attaches credentials for Claude Tag's Gong connector, performs the injection at the network boundary. That point is outside the sandbox.

| Question | Answer |
| :- | :- |
| Identity used with Gong | Claude's own credential |
| Generated by | A Gong technical admin, ideally a dedicated account |
| Type | HTTP Basic |
| Required values | Access key and access key secret |
| Injected by | Agent Proxy, outside the sandbox |